A data platform engineer worries that AI workflows built by colleagues will hit live systems for figures that already sit in the warehouse. She wants the routing rules set in one place.

Jamf's Nick Benyo told Anthropic his team was looking at Claude Cowork plugins for this. He defined a plugin as a bundle of related skills and configurations that ships as a unit. A skill that needs data, he said, should not have to know whether to hit a live API or a warehouse. Plugins can set those guardrails through the MCPs (integrations) they include and the logic in their skills. In his example, a plugin might route to the data warehouse first for anything historical or aggregated, and reach live sources only when a request needs real-time data. That keeps API load down and responses fast, and the user never has to think about the data's origin.